To keep interns from burning through tokens, a subtitle-translation studio runs its own counter that resets at midnight and often drifts out of step.

Claude Platform can enforce a daily cap itself. For a rate limit group whose `group.type` is `model_group`, the Set Workspace Rate Limits endpoint of the Rate Limits API accepts `tokens_per_day`, shown here in Python with example IDs:

```python
client = anthropic.Anthropic()

client.organization.workspaces.rate_limits.update(
    "rlt_01NwFawrTvAijwqn8AjKVBPS",
    workspace_id="wrkspc_01JwQvzr7rXLA5AGx3HKfFUJ",
    limits=[{"type": "tokens_per_day", "value": 2000000}],
)
```

The other settable types for a model group are `requests_per_minute`, `input_tokens_per_minute`, `output_tokens_per_minute`, `input_tokens_per_minute_cache_aware`, and `tokens_per_minute`. Two fast mode types, `fast_itpmca` (input tokens per minute, cache-aware) and `fast_otpm` (output tokens per minute), are accepted where the list endpoints show them for the organization.

The client reads an Admin API key from `ANTHROPIC_API_KEY`. Changes take effect within about an hour, and Claude Platform on AWS doesn't offer this call.